**Could someone show me the YAML for giving one team its own Bedrock account in the Claude apps gateway, with a shared fallback for everybody?**

List a named upstream for each team with its own role and identity provider group, then finish with an upstream that has no `groups` list:

```yaml
upstreams:
  - name: bedrock-payments
    provider: bedrock
    region: us-east-1
    auth: {}
    assume_role:
      role_arn: arn:aws:iam::111111111111:role/claude-gateway-bedrock
    groups: [payments-eng]
  - name: bedrock-shared
    provider: bedrock
    region: us-east-1
    auth: {}
```

Here `assume_role` reaches the payments team's account, and `groups` limits that upstream to `payments-eng` members. For another team, repeat the first block with a different name, role and group. `bedrock-shared` is open to every developer, which is why it goes at the end. The `groups` key needs Claude Code v2.1.314 or later on every gateway replica.